**Rolling out routine defaults without interrupting anyone**

Priya runs engineering operations at a logistics company on Claude for Teams. She wants every developer's Claude Code to share a model choice and timeouts, and she worries that each change will halt people with a prompt.

Server-managed settings, which an Owner edits under **Organization settings > Claude Code > Managed settings** on claude.ai, can carry these values in an `env` block. Claude Code applies several kinds of delivered variable without its security approval dialog: feature and command toggles; model selection and behavior settings like `ANTHROPIC_MODEL`, `DISABLE_PROMPT_CACHING` and `CLAUDE_CODE_EFFORT_LEVEL`; terminal UI and accessibility options; and numeric limits, budgets and timeouts. Context window and compaction settings such as `DISABLE_AUTO_COMPACT` also go through unprompted.

One context variable is excluded. `CLAUDE_CODE_DISABLE_1M_CONTEXT` needs the user's approval in sessions where Claude Code asks for it, such as those authenticating with an API key.